`getting-started` is one of three skills in Google Ads by Markifact, a plugin in the Claude marketplace made by Markifact. It teaches how to use the Markifact plugin to discover and run marketing operations, how to select connections and accounts, and how to work with files. Its description says to use it for onboarding or for guidance on the plugin's workflow.